**Common causes of "Remote credentials fetch failed"**

"Remote credentials fetch failed" in Claude Code often traces to the network: a firewall or proxy may be blocking the outbound HTTPS request, and Remote Control (remote access to a local session) requires the Anthropic API on port 443. When `Session creation failed — see debug log` shows up as well, the failure came earlier in setup. Search the debug log for `code-session` to locate it; this command writes the log:

```bash
claude --remote-control --debug-file claude-debug.log
```